**Questions and answers: odd behavior in the Linear × Claude Managed Agents bridge**

The bridge in `managed-agents/linear` (anthropics/claude-quickstarts) starts a Claude Managed Agents session from a Linear @mention and posts the result back to the issue.

*Why would Linear mark a session failed so quickly?* Linear expects some `agentActivity` within 10 seconds of the bridge receiving the `AgentSessionEvent`. A `{type: "thought"}` satisfies it. The quickstart says to post it first and create the Managed Agents session afterward.

*Why did replies vanish after a secret rotation?* Each reply route is protected by a signature whose key derives from `LINEAR_CLIENT_SECRET`. Rotating that secret invalidates the signatures of sessions still running, and the bridge drops their replies with a log line. In a fork, skill.md also advises keeping the verify call between the metadata read and the first Linear call, and the signature delete after delivery.

*What can disable the Anthropic webhook endpoint?* Roughly 20 consecutive failures auto-disable it. Any response other than 2xx triggers a retry, so the handler should return 2xx once it has handled an event or chosen to ignore it.

*Why does the bridge ack some Linear errors?* Retrying cannot repair them, and throwing would add to that failure count. No token for the org, a revoked install, a refused token refresh and an agent session closed by Linear are all logged and acked.

*Why might Stop start another run in a modified bridge?* Linear delivers Stop as a `prompted` event whose activity carries `signal: "stop"`, so code that treats it as a prompt creates a second session. The quickstart's `src/agent.ts` instead finds the Claude session working on that Linear session, sends `user.interrupt` on a best-effort basis, and posts "Stopped." The idle webhook then leaves out the interrupted run's half-finished text.